After each feature, Marco asks Claude Code to review the diff for problems, then has it fix everything on the list. A month later his small invoicing service has wrapper classes nobody needed and tests for inputs that can never arrive.

The cause is in his review prompt. A reviewer asked to find problems will always find something, and fixing every finding produces extra abstraction layers and tests for cases that can't happen. A review prompt in Claude Code should keep a `skip style` instruction and ask only for gaps that affect correctness. This prompt, written for a rate limiter, shows the pattern:

```text
use a subagent to review the rate limiter diff against SPEC.md, check every requirement is implemented and the listed edge cases have tests, report gaps that affect correctness and skip style
```

Marco can swap in his own diff and plan, leaving the closing words in place.